A network engineer at a state transportation agency is asked to prepare staff laptops so that Claude can look through Outlook mail and calendars. She assumes the traffic will pass through an Anthropic server and starts drafting a firewall rule for one.

That rule is unnecessary for this traffic. The Microsoft 365 connector for Claude Desktop, which administrators set up for Claude for Government, runs on each member's machine and calls Microsoft directly from there. Each device therefore needs outbound HTTPS access to two Microsoft hosts for the agency's cloud: the Microsoft Entra sign-in host and the Microsoft Graph host. On the Commercial cloud, for example, those are `login.microsoftonline.com` and `graph.microsoft.com`. The connector's Microsoft 365 calls need no outbound access to any Anthropic host. File downloads from OneDrive and SharePoint need additional Microsoft hosts.